A run on a hard mathematics problem can turn up results that go beyond the chosen goal, and the planning judge may decide not to make them the new goal. Those results are not discarded. They keep their place in the run's ledger of claims as ordinary lines with the status PROVED or OPEN, and in the final proof they go under the heading "Other routes". The rule comes from the judge's plan brief in `/math-proof:siege`, part of the math-proof plugin in Anthropic's claude-plugins-official repository.